A shopper who wants Claude to surface reward links and reward rates for online stores can find a plugin for that purpose in the Claude marketplace on claude.com. The links belong to the Paybooc Shopping Rewards program and lead to partner online stores. The plugin that supplies them is named Paybooc, and its marketplace entry carries an "Add to Claude" option.